**Design note: planning a Claude-made Android widget that uses a connected app**

A home screen widget made with Claude for Android (beta on the Pro, Max, and Ultra plans) can use one connected app, also called a connector. Four behaviors are worth knowing before asking Claude to build one.

*Settle the services and actions early.* Counts and lists that you enter are stored on the device. Asking Claude later to change which services or actions the widget uses wipes those entries. Disconnecting or turning off an app that the widget relies on wipes them as well.

*Revoking access costs the saved data.* The widget's page has a menu at the top with a "Permissions" item, where a switch takes back access to Claude or a connected app. For a widget that uses a connected app or data from a scheduled task (a recurring run that Claude sets up in the chat), turning the switch off deletes the saved data, so the Claude app asks first. The widget then pauses until you tap "Allow" again.

*Sensitive numbers can arrive from the app.* Claude is instructed to keep passwords and bank, card, or government ID numbers out of a widget. That instruction doesn't guarantee a clean display, since text pulled from a connected app can still contain one. Your home screen app can read whatever the widget shows.

*Sent requests outlast the widget.* Anything the widget has already sent to Claude, safety checks included, is retained according to Anthropic's data retention practices. Deleting the widget doesn't change that.